**Why an earlier file read is gone from an agent's context**

An agent on the Claude API may have read a document several tool calls ago and now hold only a placeholder where the file's contents used to be. That happens when the read has fallen outside the window of most recent tool uses whose results are retained, a window whose size is given by `keep`. Older, re-fetchable results are swapped out while the calls themselves stay on record. The feature responsible is tool-result clearing.